Marcus maintains build scripts for a fitness company's streaming classes. A colleague told him to use only the toolkit files that came with the vendor's download, and he wanted to know where those files were and where they had to go.

In the Zoom Video SDK for Linux, the bundled Qt5 libraries are located in the SDK samples. The Qt5 dependencies guide in the partner-built Zoom plugin, in Anthropic's knowledge-work-plugins repository, copies them into the SDK library directory with one command, run from the extracted `zoom-video-sdk-linux_x86_64` directory:

```bash
# Qt5 libs are in SDK samples
cp -r samples/qt_libs/Qt/lib/* lib/zoom_video_sdk/
```

The origin is `samples/qt_libs/Qt/lib/` and the destination is `lib/zoom_video_sdk/`. Marcus needs these particular copies because the Zoom SDK requires its own bundled Qt5, and the guide says system Qt5 should not be installed. This copy is the second of the four setup steps.